**The upgrade is stuck printing the same waiting message**

A newsroom runs research agents on Kubernetes. During `helm upgrade`, nothing advances, and one line about waiting keeps scrolling past.

Self-hosted Claude Managed Agents runs a migration, a database schema change, before its servers start. Either of these messages, repeated in the migration log, means that a different transaction is blocking it:

```text
a migration still waits for {lock}
the database ended a migration's wait for {lock}
```

The newsroom's developer may be tempted to kill the blocker immediately. The better choice, where possible, is to let that transaction complete, because ending it discards whatever work it hasn't committed. Terminating it with `SELECT pg_terminate_backend(<pid>);` remains an option when waiting isn't possible. Once the migration's Job finishes or fails, he runs `helm upgrade` again.